**`usage.fallback_credit.status`**

`usage.fallback_credit.status` reports whether a retry redeemed its token in the Claude fallback credit beta (`fallback-credit-2026-07-01`), which credits cached input when a refused request is retried on a fallback model. Read it when the retry succeeded yet the cache was billed as a write.

- `not_applied`: the `reason` field names the check that failed. A corrected retry can often still redeem the token within 5 minutes.
- `redeemed`: the credit applied, but it covers only the part that the first model read from its cache.